During a cup final, a sports commentary site generates match summaries at many times its usual volume, using the premium quicker-output option. Some calls fail with status `429` and others with `529`, and the developer suspects malformed requests.

These statuses point to limits or capacity. In Claude's fast mode, enabled with `speed: "fast"` on a Messages API request to a model such as Claude Opus 5.5, a request returns a `429` or `529` error when it exceeds fast mode's rate limits, its ramp limits, or its capacity. The rate limit is dedicated to fast mode and separate from standard rate limits. Ramp limits concern sharp increases in usage, so a match-day spike can produce a `429` even while the site is under its fast mode rate limit. The error handling should therefore expect both `429` and `529` on fast requests.